A corporate development manager wants to see how an acquisition candidate is valued against similar businesses, but she has no list of which businesses to use.

The Investment Banking / M&A version of the tear-sheet skill in S&P Global's partner-built plugin (GitHub repository anthropics/financial-services) handles both cases in its Trading Comps table. If she names comparable companies, or comps, each gets its own column. If she names none, the skill tells Claude to use the competitors tool to identify 3-5 public peers, pull their multiples and operating metrics, and include them. The skill's reasoning is that a company-only table without peer context is incomplete for any banking use case.

Peer queries can come up empty. If only the company's own multiples are available after those attempts, the tear sheet shows them and lists selected peer names below the table. For private companies, Trading Comps is skipped.